Spotify started using large language models (LLMs) to automate code changes early, according to Niklas Gustavsson, its Chief Architect and VP of Engineering. In his Office Hours interview with Boris Cherny he placed that work before Claude, in the "early GPT days," and called it a real struggle to begin with. Once the company worked out how to use LLMs and judges together, the results were inspiring. He added that they did not fix all of Spotify's problems but gave insight into where things were heading.